# Case study: three similar refusals from Claude Tag in Slack group DMs

Marco helps colleagues with Slack questions. Several of them report that Claude Tag refused a mention in a group DM, a direct message among several people. He asks each for the exact wording, because the wording separates the causes.

Dana saw "Your Claude admin has disabled sending direct messages to Claude." She objects that hers is a group conversation. Marco explains that the admin's switch for direct messages covers group DMs too. She can ask in a channel, or ask the admin about turning direct messages on.

Lee saw "Claude is disabled in this channel." Despite the word "channel," the cause is wider: an admin turned Claude off for the workspace. The step for Lee is to ask the admin about turning Claude on for the workspace.

Sam saw "Group DMs aren't supported yet. Try a channel or a 1:1 DM instead." This reply doesn't mean Claude Tag never works in group DMs. It means that who is in this group DM, or how Slack shares it, keeps Claude from answering. The reply itself names two alternatives, a channel or a one-to-one DM.

A fourth colleague, Noor, reports something different from these three. She saw "This workspace only lets people with a connected Claude account work with me." and the others in her group DM can't find it. That notice is visible only to the sender. An admin restricted who can use Claude, and Noor can resolve it by connecting her Claude account and sending the message again.